At a recipe-app company, the developer who runs self-hosted Claude Managed Agents is deciding who should hear about risky agent sessions. He lists the on-call engineer and the product manager, assuming each gets a separate note or perhaps only some of the alerts.

The self-hosted server handles recipients as one group. Every risk detection email, whether about new high-risk sessions or a paused agent, goes to all the addresses in `mail.recipients`. Each recipient can also see the other addresses on the message.

```yaml
mail:
  host: smtp.example.com
  from: cma-server@example.com
  recipients:
    - oncall@example.com
    - product@example.com
```

With this settings file, both people get every alert and see each other listed. He should add only people who want all alerts and whose addresses can be visible to the rest. Each address is written with no display name.